# Questions about the MCP tunnel proxy log in Claude Enterprise

The proxy is the part of an MCP tunnel install that forwards connector requests to your MCP servers. On a research preview tunnel in claude.ai, these answers hold only for release 3.0.0 or later.

**The log says `request completed` with status 421. Did the proxy reject the request?**
No. Whatever the MCP server answers, the proxy returns unchanged. A 421 or a redirect in that line therefore comes from the server, and the correction belongs in the server's settings or in the connector URL.

**Is one `tls handshake failed` line a problem?**
A lone line during a reconnect is expected. If it appears for each request, Anthropic is rejecting the proxy's certificate. Check four causes: the certificate authority (CA) isn't active on the tunnel, the route name contains an underscore, the server certificate expired, or a certificate that you supplied misses a requirement.

**Can I switch off IP validation to clear `IP validation failed`?**
Keep it on. Look up the address that the MCP server's hostname resolves to, from the proxy's host or, on Helm, from a pod in the cluster:

```bash
dig +short docs-mcp.example.corp
```

Allowing another address range is the right step only when that address is legitimate.

**Nothing helped. What does Anthropic need from me?**
Your Anthropic account team needs the tunnel ID and domain, the time of the failure, the output of the tunnel client's `doctor` command, and the relevant log lines. Read those lines before sending them, since logs can hold sensitive data.